Kwame, who maintains a gym's class-booking widget, has been taking screenshots of Claude, sampling colors with an eyedropper, and guessing whether the user is in dark mode. He wonders whether the chat could simply tell his widget how it looks.

It does. Claude passes a `hostContext` object to an MCP App during the `connect()` handshake of the `App` class from `@modelcontextprotocol/ext-apps`. Three of its fields concern theming. `theme` is either `"light"` or `"dark"`. `styles.variables` holds CSS custom properties such as the `--color-text-*` family. `styles.css.fonts` holds `@font-face` rules for Anthropic Sans, served from `https://assets.claude.ai`, an origin that the UI resource must list in `_meta.ui.csp.resourceDomains` for the fonts to load. Kwame reads the object with `getHostContext()` once `connect()` resolves and passes each field to `applyDocumentTheme`, `applyHostStyleVariables` and `applyHostFonts` respectively.